**What will users see on the approval page?**

*I'm writing help text for our Sign in with Claude button. We only need to know who the person is and their email. What does Claude ask them, and do they have to pick an organization?*

Request the scopes `openid email`. Scopes name what your app asks for, and these two get the user's identity and email address. The approval page lists them as **Confirm your identity** and **Share your email address**, so your help text can quote those labels.

If you later want the user's name too, add the `profile` scope, making the value `openid email profile`. For these scopes, the approval page doesn't ask for an organization. Sign in with Claude is in beta, so this behavior can change.